Twelve tasks, each run for two reps on `KIT_MODEL=claude-opus-5`, formed the baseline for the single-agent-loop-kit support-desk example run on 2026-10-08. The measurement tracked how many tasks were completed, the latency, tokens and model calls for each task, and the movement of the score from rep to rep. Grading looked at backend actions and the text of the reply rather than the route taken, and tags split the tasks into slices per agent. These end-to-end tasks came from `evals/golden.jsonl`, run with `evals/run_eval.py`, and the main metric agreed that day was golden task completion.